Kenji monitors endpoint alerts for a software consultancy. Developers tell him that Claude Code Desktop builds and edits files all day in their Linux distributions on Windows, yet his detection console shows none of those processes.

The gap is expected. WSL sessions run in the WSL 2 utility VM, and Windows-side endpoint detection sensors can't see processes inside it. To observe process and file activity in the distribution, Kenji consults his endpoint detection vendor's WSL guidance, looking for a Linux sensor that can run inside the distribution and for the exclusions that sensor needs.

He has a second question: which tools did Claude Code call? For a record of Claude Code's tool calls in WSL sessions, he sets up OpenTelemetry events. The Linux sensor covers in-distro processes and files, and the OpenTelemetry events cover the tool calls.